Copying the approval setting from the built-in tools to her own linter tool, a developer of an aquarium-monitoring app pasted the whole wrapper object along with it. The two kinds of tool in a Claude Managed Agents agent definition (`POST /v1/agents`, beta header `managed-agents-2026-04-01`) hold the permission policy in different places. On the built-in `agent_toolset_20260401` entry it is nested inside `default_config`. On a `custom` entry, `permission_policy` sits directly on the tool. With the `auto` policy a call can pause for approval. When nobody is watching the run, the answer is `deny`, and answering `allow` to every paused call is never right.

```json
"tools": [
  {
    "type": "agent_toolset_20260401",
    "default_config": { "permission_policy": { "type": "auto" } },
    "configs": [
      { "name": "web_fetch", "enabled": false },
      { "name": "web_search", "enabled": false }
    ]
  },
  {
    "type": "custom",
    "name": "run_linter",
    "description": "Run the project linter on a file",
    "input_schema": {
      "type": "object",
      "properties": { "file_path": { "type": "string", "description": "Path to lint" } },
      "required": ["file_path"]
    },
    "permission_policy": { "type": "auto" }
  }
]
```